A server URL supplied by a user may lead to a new-style or an old-style Model Context Protocol (MCP) server. A client that wants to handle both should take the URL and start by sending a POST request whose `Accept` header names `application/json` as well as `text/event-stream`. When that request goes through, the client can treat the server as a Streamable HTTP server. This is how revision 2026-07-28 opens the procedure for staying compatible with the deprecated HTTP+SSE transport of version 2024-11-05.